**Building a cost calculator that covers several Claude models. Can the cache-hit discount be a single constant?**

Make it a per-model field. A cache read, meaning input served from the prompt cache on the Claude API, costs a small fraction of the base input price, but that fraction is not the same for every Claude model. A hard-coded constant would misprice some rows of your calculator.

Look up the cache-read rate on the Pricing page for each model you support, and apply it to the input that is shared and byte-stable across requests, since that is the part caching can reprice. When a workload moves to another model, redo the lookup instead of carrying the earlier figure over.